Immediate delivery of tool input can be had in the Claude API in exchange for giving up the API's validation of that input. A client that accepts this trade receives the first fragment right away and further, longer fragments as they are generated, but it must be ready for the accumulated JSON to be invalid. The choice is made tool by tool with `eager_input_streaming: true`. Tools that also have `strict: true` remain checked on Claude Opus 5.6 and Claude Sonnet 5.6.